**Q: With `find_one_by` in Anthropic's `anthropic_beta_bedrock_memory` Terraform data source, I believe leaving `depth` unset lists everything under the prefix, however deep it's nested. Have I got that right?**

You have. `depth` is a Number that sets how far below `path_prefix` to list, where `path_prefix` is the leading part of a memory's path, such as `/notes/`. It defaults to `0`, and `0` lists every memory below the prefix.

Pass `1` when you want only the direct children of the prefix. Deeper memories are then grouped into `memory_prefix` items.

```hcl
data "anthropic_beta_bedrock_memory" "example" {
  memory_store_id = "memstore_..."

  find_one_by = {
    path_prefix = "/notes/"
    depth       = 1
  }
}
```